# Date arithmetic for the daily Security posture re-read

A collector that sends Security posture activities from the Claude Compliance API Activity Feed to a security information and event management (SIEM) system runs two jobs: a frequent read of the last 4 hours and a daily re-read of the last 15 days. The daily job also catches an activity that becomes queryable as much as 14 days after its `created_at`, and it records its start time each time it completes. The problems below all use UTC.

**Problem 1.** The daily re-read that began at `2026-12-01T06:00:00Z` completed. Which stored IDs may leave the deduplication store?
Only those stored more than 16 days before that start, which means before `2026-11-15T06:00:00Z`. An `id` stored on 20 November stays.

**Problem 2.** At 09:10 a request in the frequent job still fails after the Compliance API error-handling retries. What happens?
The run ends. The next run reads its full 4-hour window, so no resume point is needed.

**Problem 3.** The frequent job is down from 09:10 until 15:30. Which job reads the activities from 10:00?
The outage is longer than 4 hours, and a run at 15:30 reaches back only to 11:30. The next daily re-read reads the missed activities.

**Problem 4.** No daily re-read completes after 1 December, and the job next runs on 5 December. What is `created_at.gte`?
More than a day has passed since the latest recorded start, so count 15 days back from that start: `2026-11-16T06:00:00Z`.

**Problem 5.** No start time has been recorded at all.
Set `created_at.gte` as far back as you need. The feed keeps activities for 6 years.